**Q: Will a message thread stay alive while my async video-transcoding tool is still working? It usually needs eight minutes or so.**

Don't count on it. Message threads, in beta on the Messages API, are short-lived: a thread expires 5 minutes after its last request, and each response that the API stores restarts those 5 minutes. An async tool call that runs for minutes can outlast it. The request that delivers the transcoder's late result then returns a 404 with code `thread_not_found`.

Recovery is a replay. Keep your own copy of the conversation and send all of it, result included, in a new request with `"thread": {"type": "create"}`. If this would happen to most of your late results, send the conversation without `thread`.